Integrations that manage tunnels through the Admin API paths at `/v1/organizations/tunnels` can still reach them while a migration window lasts, but those endpoints have been superseded. Their replacement in the Claude API is the Tunnels API, with routes under `/v1/tunnels`. Moving over means adding the header `anthropic-beta: mcp-tunnels-2026-06-22`, and it means building on a research preview that can change with no deprecation period.